# Test cases for a Python parser of Security posture results

A parser for the Compliance API response from `GET /v1/compliance/organizations/{organization_id}/security_posture` should be tested against nulls and unknown values. These Python helpers take an entry of `controls` or its `attestation` object.

```python
def in_effect(attestation):
    return attestation["state"] in ("in_force", None)

def attester(attestation):
    who = attestation["attested_by"]
    return who["user_id"] if who else None

def is_passed(control):
    return control["rating"] == "passed"

sample = {"state": None, "attested_at": "2026-11-02T09:30:00.008771Z",
          "comment": None, "attested_by": None}

assert in_effect(sample)
assert not in_effect({**sample, "state": "review_due"})
assert not in_effect({**sample, "state": "some_new_state"})
assert attester(sample) is None
assert is_passed({"status": "some_new_status", "rating": "passed"})
assert not is_passed({"status": "passed", "rating": "some_new_rating"})
```

**The fixture.** An attestation has four fields: `state`, `attested_at` (an RFC 3339 UTC time), `comment` and `attested_by`. A `comment` runs to 2,000 characters at most. It is `null` when none was saved or when the top-level `comments_status` is anything other than `available`.

**State cases.** A `null` state equals `in_force` and occurs only on a manual control. `review_due`, `setting_changed` and `check_passing` mean not in effect, and an unfamiliar state is treated likewise.

**Attester case.** When present, `attested_by` has `type` `user_actor` and a `user_id` beginning with `user_`. It is `null` if the key has neither `read:compliance_user_data` nor `read:org_audit`, if the person's account is deleted or being deleted, or if the endpoint does not return the attester for that organization.

**Unknown values.** `status` explains a result, and every status has a single `rating`: `passed`, `failed`, `not_attested` or `descriptive`. New values can be added, so an unknown status is counted by its rating, and an unknown rating is read as not Passed. The `some_new_` strings above are placeholders for such values.